**A blocked user still gets Claude notifications on her phone. What else slips through the Mobile app restriction?**

Notifications are a known limitation of this Team and Enterprise setting. Blocked apps may still show ones sent before the restriction, ones from the user's other accounts or organizations, and product updates from Anthropic (not in Claude Duet). Mobile browsers may also show notifications, including short previews of Claude's responses.

Dictation and read aloud may occasionally work in blocked apps, including Claude Duet. With the Block unmanaged apps option, some web content inside Claude for iOS, such as artifacts, may still open. One limitation goes in the other direction: computers that run Android are treated as mobile devices.